Claude Fable 5.2, Claude Opus 5.6, Claude Sonnet 5.6, and Claude Haiku 5.5 share the same size limits: a context window of 1M tokens and a max output of 128K tokens on the synchronous Messages API. They split on reliable knowledge cutoff, the date through which knowledge is most extensive and reliable. Claude Opus 5.6 and Claude Sonnet 5.6 reach October 2026, while Claude Fable 5.2 and Claude Haiku 5.5 reach June 2026.